An on-call engineer, Lucía, gets an alert that says only "403" from the job that refreshes her company's MCP tunnel credential. The job discards the response body, so she has nothing beyond the status number to go on.

The job calls the Rotate Tunnel Token endpoint of the Claude Admin API, `POST /v1/organizations/tunnels/{tunnel_id}/rotate_token`. That endpoint can return the general HTTP errors that any method can, and it also has a specific error code, `sandbox_egress_restricted`, which comes with HTTP status 403.

The code appears in the response body as the value of `error.details.error_code`. Lucía changes the job to log that field on failure, so the next alert shows whether the 403 carried `sandbox_egress_restricted`.

She also notes that the endpoint is deprecated: `/v1/tunnels` on the Claude API supersedes it, and removal follows a migration window.